Halted sandboxes are not enough to keep sessions stopped in the claude-quickstarts `openshell-policy/` demo: the dispatcher refuses them only once the stop is written to the ledger. A full disk or a permissions problem produces `THE STOP IS NOT RECORDED`, and those sessions would be served again until the disk is fixed and the identical `agentpolicy stop` is repeated. Undoing a recorded stop involves lifting it, freeing the work item stuck in `stopping`, and interrupting the session so the next message runs. Given the same scope, and API credentials for finding stuck items, `agentpolicy resume` does this.